A film student writing prompts for a talking-avatar ad falls back on habit and starts describing how the camera should move toward the presenter. The UGC video pipeline of the QuickDesign skill (anthropics/claude-plugins-community repository) says not to write camera-motion verbs in segment prompts for Seedance 2.0 reference-to-video. It offers two alternatives. The prompt can describe the first-frame composition, meaning what the shot looks like as the segment begins. Or it can omit framing entirely on segments that should match the natural framing of the reference image. The pipeline's framing-progression style shows the idea at work: every segment uses the same source image, and only the middle segments get explicit closer framing. For the student, that means stating the closer composition in a middle segment's prompt and leaving framing unmentioned wherever the reference image's own framing is wanted.